**Q: How much engineering should I estimate for the worker of a self-hosted sandbox on Claude Models on Google Cloud (Anthropic managed)? Hoping it's a CLI command or an SDK helper.**

Estimate for custom code. Self-hosted sandboxes are available on Claude Models on Google Cloud (Anthropic managed) as a beta feature, but both shortcuts you're hoping for are missing there: the `ant beta:worker` command isn't supported, and the SDK worker helpers aren't either. You write the worker yourself, against the Environments Work endpoints.

Two more conditions affect the design. The worker authenticates with Google Cloud credentials rather than an environment key, and its sessions can't use memory stores.